**The Artifact tool and claude.ai artifact links**

The Artifact tool became Claude's way to read claude.ai artifact links in Claude Code 2.1.277, released September 18, 2026. The release improved link handling so that Claude used it instead of WebFetch for those links. One condition applied: the switch held when the Artifact tool was available.